Each morning a sailing club's noticeboard screen should fill, word by word, with a short motto from Claude. The member coding it in Go tried putting the prompt into the request as a bare string and needs to know the proper shape for what the user says.

A streaming request in the Claude API Go SDK takes `Messages` as a `[]anthropic.MessageParam`. A user turn is made in two layers: `anthropic.NewTextBlock("...")` holds the text, and `anthropic.NewUserMessage(...)` wraps that block. The documented example sets `Model: "claude-opus-5-6"` and `MaxTokens: 64000` alongside it.

```go
stream := client.Messages.NewStreaming(context.Background(), anthropic.MessageNewParams{
    Model:     "claude-opus-5-6",
    MaxTokens: 64000,
    Messages: []anthropic.MessageParam{
        anthropic.NewUserMessage(anthropic.NewTextBlock("Write a motto for sailors")),
    },
})
defer stream.Close()
```

All three fields belong to `anthropic.MessageNewParams`. The program then reads events with `for stream.Next()` and `stream.Current()`, and checks `stream.Err()` once the loop ends.